**I turned on `allow_package_managers` in my Managed Agents environment. Installs work, so why can't the sandbox call our own API?**

The flag is narrower than general internet access. In a Claude Managed Agents (beta) cloud environment, `"networking": {"type": "limited", "allow_package_managers": True}` lets the sandbox reach the package registries and code hosts, which explains the working installs. Any other host has to be added to `allowed_hosts`. In Python:

```python
environment = client.beta.environments.create(
    name="api-access",
    config={
        "type": "cloud",
        "networking": {
            "type": "limited",
            "allow_package_managers": True,
            "allowed_hosts": ["api.example.com"],
        },
    },
)
```

Replace `api.example.com` with your API's bare hostname, leaving out any URL scheme, port or path.